The operations lead at a recipe-sharing site has a catalog full of uploads that nobody finds, because the entries carry bare file names and little else. He wonders whether any large platform has handed the labeling work to an AI model.

Scribd, Inc. has. According to Anthropic's case study, the company uses Claude to generate high-quality metadata for millions of user-uploaded documents. Metadata here means the information attached to a file, such as its title, description or category. The purpose is twofold: to improve content discoverability, so that people can locate relevant material, and to drive user engagement across Scribd, Inc.'s global platforms. In practice, Claude-generated descriptions were added to document pages, where a visitor sees them at first glance.